**Curious what Claude actually reads after a tab operation, given that I only send structured data.**

In the Claude API's browser use tool (`browser_toolset_20260801`), the API writes that text from the call's input or your `browser_state` block (the tab report):

- `switch_tab` gives `Switched to tab {tab_id}` and `close_tab` gives `Closed tab {tab_id}`, both using the call's `input.tab_id`.
- `new_tab` gives `Created new tab with tab_id: {tab_id}, URL: {url}. It is now the current tab.`, filled from the entry marked `active: true`.
- `list_tabs` gives `No tabs available` when `tabs` is empty. Otherwise it lists one line per tab, with `(current)` on the active tab only:

```text
Available tabs:
  • tab_id tab-1: "Documentation" (https://example.com/docs) (current)
  • tab_id tab-2: "Pricing" (https://example.com/pricing)
```